**Handing a long job to a connector without a terminal**

To have a supporting claude.ai connector run something lengthy, such as a report export, on its own server, you can open a new chat in the unified Claude experience on a Pro, Max, Ultra, Team, or Enterprise plan. A new cloud-run session begun with the message box's **Cowork** option also qualifies. In Claude Code, so do cloud sessions you start and cloud scheduled tasks you create, as long as both use Anthropic-hosted environments. In each of these, a tool call can become an MCP task, a job run by the Model Context Protocol server.